**Q: Walk me through it: a developer selects our Claude Code self-hosted environment and starts a cloud session. What happens next?**

1. Anthropic's control plane places the session on your environment's queue.
2. A runner, the program on hosts inside your network that executes sessions, claims it from the queue.
3. The runner clones the repository the developer chose, authenticating to your git host with credentials you configure.
4. The runner starts a Claude Code process on your host to run the session.

Queue polling is outbound HTTPS to `api.anthropic.com`, and Anthropic never connects into your network. Self-hosted environments are a public beta feature for Team and Enterprise organizations, off by default until an Owner enables them.